Two teams at a telecom operator hand over their Claude add-ons differently: one delivers a zip file, the other a folder of loose files. One Python script has to publish both.

For a Claude Enterprise organization, the Plugins API call in the Python SDK is `client.organization.plugins.create(...)`, with an Enterprise Admin API key that has the `write:plugins` scope. An archive is passed as an open file:

```python
with open("dist/sales-toolkit.zip", "rb") as archive:
    plugin = client.organization.plugins.create(
        files=[archive],
        release_notes="First release",
    )
```

Loose files go in as `(filename, file)` tuples, optionally with a `marketplace_id`:

```python
with (
    open(".claude-plugin/plugin.json", "rb") as manifest,
    open("skills/account-research/SKILL.md", "rb") as skill_md,
):
    plugin = client.organization.plugins.create(
        files=[
            (".claude-plugin/plugin.json", manifest),
            ("skills/account-research/SKILL.md", skill_md),
        ],
        marketplace_id="marketplace_01Lp8uM5qS1yG6tV3aW4kQ7r",
    )
```

The tuple matters because the SDK sends a bare file object under its base name alone. The file's path within the plugin is lost, and a manifest arriving as just `plugin.json` is not found. In both snippets, `client` is `anthropic.Anthropic()`.